Automatic prompt caching, the recommended starting point in the Claude API TypeScript SDK, caches the last cacheable block of a request on the developer's behalf. It is switched on by `cache_control: { type: "ephemeral" }` written as a top-level field of the object passed to `client.messages.create`. No individual content block has to carry a marker.

```typescript
const response = await client.messages.create({
  model: "claude-opus-5-6",
  max_tokens: 16000,
  cache_control: { type: "ephemeral" },
  system: "You know this product manual thoroughly...",
  messages: [{ role: "user", content: "List the setup steps" }],
});
```